The Change Playbook, `change_playbook.md`, is a reference file in the ad-manager skill of Anthropic's small-business plugin, published in the GitHub repository anthropics/knowledge-work-plugins. It lists the ad account changes worth making and the approval gate that each one needs before it happens. The file rests on one premise: every change it covers spends, stops or redirects the owner's money. From that it draws a line between advice and action, in its own words: "Recommending one is free. Making one requires a fresh yes."